**Workflow review: why a Claude Pro subscriber's usage credit costs ran high**

Marco enabled usage credits so that Claude keeps working, at standard API rates, after his Pro plan's included limits are used up. These are review comments on his habits.

**"I chat in the morning and use Claude Code in the afternoon, so the two don't add up."** They do add up. Usage across Claude conversations and the Claude Code terminal is combined against the plan's limits, and credits apply to both.

**"Files in my project are free because they're already stored."** Project documents count toward context when they are used in a conversation, and credits apply to every token processed, project content included. Keeping frequently referenced documents in project knowledge remains better practice than re-uploading them.

**"I run everything on Opus."** For most tasks, switch to the most efficient Haiku model or the most recent Sonnet model. Both have lower token costs than Opus models.

**"I keep one long chat for all topics."** Start a new conversation when the subject changes, which minimizes the size of the context window.

**"Once I'm on credits, my limits must reset later."** Credits have no effect on reset timing. A session limit still resets every five hours and the weekly limit once a week. Because the schedule holds, Marco can plan intensive sessions around the five-hour windows and draw on included usage first.

**"I set spending to unlimited on day one."** A conservative cap is the recommended starting point, raised or lowered as needs show.